Two grant writers at a county office sit side by side, both using Claude Desktop under Claude for Government. Mei can choose a model that Daniel cannot find anywhere in his list. Daniel has postponed app updates for weeks, while Mei's copy is current.

The app version is the first thing to check. Claude for Government release 2026.09.22.1 changed the model picker, the list in Claude Desktop where a member chooses a model. After that release, a model that needed a newer version of the app no longer appeared in the picker until the app was updated.

If the missing model is one that requires a newer version, Daniel's fix is to update Claude Desktop and then open the model picker again.